**Q: My cost spreadsheet says computer use adds about 735 tokens for the tool plus under 500 for the system prompt. Still valid?**

Only for the earlier tool versions. On the Claude API, `computer_20251124` and `computer_20250124` add 466–499 tokens to the system prompt, and each tool definition costs about 735 input tokens, a figure measured with `computer_20250124`. Those numbers do not describe `computer_toolset_20260801`. If you declare that toolset with its default members, use about 4,500 input tokens per request instead (about 4,590 on Claude Sonnet 5, about 4,520 on the other supported models), which already covers its member tool definitions and the tool use system prompt. Check which version string your requests send, then pick the matching figures.